**What order do session threads come back in?**

*I've been assuming that the thread list for a Claude Managed Agents session is newest first, like a feed. Is that right?*

It isn't. List Session Threads (`GET /v1/sessions/{session_id}/threads`, a beta endpoint of the Claude API) orders its results with the session's primary thread first, followed by the child threads in spawn order, which is the order in which they were spawned.

The response has two top-level fields. `data` is an array of `BetaManagedAgentsSessionThread` objects in that order. `next_page` is an opaque pagination cursor, a string when more results exist and null when there are none. If your interface needs the most recently spawned children at the top, fetch the pages and reorder them in your own code.